Anthropic's guide "Using LLMs to secure source code" (May 27, 2026) reported that some teams had gone as far as connecting their security harnesses to events. It gave three examples. A bug bounty report triggers an automated variant analysis. A security review triggers scanning and has candidate findings attached. A verified vulnerability updates the static analysis tooling so that it is prevented in the future.